Suppliers email delivery notices to a warehouse in every imaginable layout, and an inventory tool has Claude Sonnet 5.6 reduce each one to a standard line. The developer wrote two sample conversions, ran out of ideas, and can't judge whether the pair resembles real traffic closely enough.

Claude itself can help build the set of few-shot examples, the samples placed in a prompt to steer output. With current models (Claude 4.6 and later, and Claude Haiku 4.5), a developer can ask Claude to evaluate examples for relevance and diversity, or to generate additional ones based on the initial set.

```text
<examples>
  <example>{{SAMPLE_1}}</example>
  <example>{{SAMPLE_2}}</example>
</examples>

These examples will go in a prompt that converts supplier delivery emails into inventory lines. Evaluate them for relevance and diversity, then write three more based on them.
```

Two originals plus three new ones make five, within the 3–5 range that gives the best results.